Four actions on Postman folders have a matching tool that Claude can be given: create, update, delete and get. A new folder corresponds to `createFolder`, a change to `updateFolder`, a removal to `deleteFolder` and a lookup to `getFolder`. All four folder tools come with the Postman connector, which the Claude marketplace lists with the tagline "Give API context to your coding agents".